**How do I confirm, without touching the cluster, that the Claude Enterprise MCP tunnel will only run container images I've verified?**

Render the chart to a file and read it. In the directory containing `values.yaml`, plug in the chart version and digest you verified:

```bash
helm template mcp-tunnel \
  oci://us-docker.pkg.dev/anthropic-public-registry/charts/tunnel:<chart-version>@<chart-digest> \
  -n mcp-tunnel \
  -f values.yaml > rendered.yaml
```

Then go through every `image` entry in `rendered.yaml` and match its digest against the ones you verified. One exception is legitimate: if you built an image on top of a verified one so that the stack works with a forward proxy, that entry carries your own digest. Do this review before installing, whichever method you use to install.